How long is protected data unreadable to Anthropic when a key management service goes out of reach? From the moment the key stops working until the service can be reached again. The remedy on Claude Platform is to restore access to that service. The key involved is the workspace's customer-managed key (CMEK), which the organization holds in its own key management service and which is available through Enterprise Data Controls or the beta Enterprise Frontier Safeguards.